"It broke" is roughly all that a building-permit lookup assistant tells Claude when a city website misbehaves. The developer wrapped every browser action in one catch-all handler that returns the same two-word message, whatever the cause.

The assistant runs the Claude API's browser use tool (`browser_toolset_20260801`) with `claude-sonnet-5`. Its executor, the application code that carries out each browser call, writes the text of every `is_error: true` result. Claude Sonnet 5, like the other supported models, reads that text and adapts to it, so the wording should be specific.

Compare two messages for one failure:

```text
Error: navigation failed
```

```text
Error: Navigation to https://example.com/status timed out after 30 seconds. The page may be unavailable.
```

The first leaves Claude with nothing to act on. The second names the URL, the kind of failure, the wait and a likely cause. The handler should pass such details along.